**Questions and answers on everyday behavior in the Claude Code 2.1.283 release**

*Why does a skill named `claude-ai` load again?*
Version 2.1.282 reserved that name, and 2.1.283 reverted the reservation. It applied to skills, commands, workflows and MCP servers' skills and prompts, all of which load again under the name. `Skill(claude-ai:*)` rules act as ordinary prefix rules.

*Why did an artifact watch stop?*
If the watch was armed automatically rather than at the user's request, it ends once 3.5 hours pass with no activity. Publishing the artifact, or watching it again, re-arms it.

*Why does a new routine in cloud sessions default to a few minutes past the hour?*
That is the new default schedule, and it comes with a note that routines set exactly on the hour can start several minutes late.

*Can a running cloud session take a private repository that the user cannot push to?*
Yes. If the user's GitHub account can read it, the repository attaches for reading.

*What does a warning icon in the `/mcp` tool list mean?*
It marks a tool that the organization blocked. The list also fits more tools at once and scrolls with the page keys and mouse.

*Can Bash or Read open an image from an MCP tool?*
They can, because such images are now also saved to a file.

*What limits Claude's Slack search in Claude Tag?*
An admin can use "Channels Claude can search" to confine it to public channels Claude has been added to. The setting is made per organization, workspace or channel.